If a team has organized its work around Claude Code and then loses access, its members are left without a tool they depend on, mid-work, and the Claude Enterprise admin must manage the change with them. Starting without access and receiving it later carries little cost, since the admin only adds a setting to the group's role, which is possible whenever needed. Of the two ways to change surface access after the initial decision, removal is the expensive direction and granting is the cheap one.